**Host conditions after `/resume` on an SSH host**

`/resume` in Claude Desktop 6.28899.6 or later depends on conditions that must stay in place on the Linux or macOS host after a session resumes. Any Claude Code managed settings that the host has or gets must keep holding the session to Amazon Bedrock, and a launcher that starts Claude Code must keep passing on every option and variable. Otherwise the conversation is no longer held to Amazon Bedrock, and no message says so. Claude Desktop checks the host's provider up to the first message, and again only if the host's address is edited.